The capacity plan for a ferry operator's timetable chatbot has a row labeled "CCUs needed at peak." Its author saw the abbreviation on an Azure bill and assumed it was compute that must be sized in advance.

The row should go. CCU stands for Claude Consumption Unit, a unit of measure used solely for Marketplace Platform invoicing. When a customer accesses Claude through certain Marketplace Platforms, such as Claude in Microsoft Foundry or Claude Platform on AWS, usage is invoiced in CCUs rather than per MTok (million tokens). The number expresses fees owed: 100 CCU represent $1.00 USD after any discounts. For the ferry chatbot, which runs on Claude in Microsoft Foundry, the CCU count belongs in the cost sheet as the invoiced form of its token usage.